**Counting programs from a change record**

Dmitri, a data engineer at a retailer, is asked for a weekly summary naming each program that was added to or removed from the lists controlling what Claude may operate on staff computers. He planned to derive it from change records.

The Compliance API activity feed (`GET /v1/compliance/activities`) cannot supply those names. Its two updates for the computer use app lists, `claude_computer_use_denied_apps_changed` and `claude_computer_use_allowed_apps_changed`, give only the number of app IDs on the list. They never include the IDs themselves or what was added or removed.

Two cautions follow. One app can have several IDs, so the number is not a count of apps. The number can also stay the same across a change:

```json
{
  "type": "claude_computer_use_allowed_apps_changed",
  "current_value": 6,
  "previous_value": 6
}
```

Dmitri's summary can report that a list was changed and how many IDs it holds.